Hana fixes bugs in a second checkout of her game studio's repository, a linked git worktree whose shared `.git` directory sits elsewhere in her home folder. She wants Claude's commands barred from reading outside the project, but she expects commits to fail because git depends on that shared directory.

She can set `permissions.blockReadsOutsideWorkingDirectories` to `true` in Claude Code (v2.1.257 or later) and turn on sandboxing without breaking git. The block denies sandboxed commands read access to her home directory, but it makes an allowance for this layout. When the session's working directory is a linked git worktree, the repository's common `.git` directory remains both readable and writable to sandboxed commands, so git keeps working there. The same holds when Claude Code enters the worktree partway through a session instead of starting in it.